Which categories a launch is checked against, and to what depth, is recorded under "Review framework" in the profile of Anthropic's product-legal plugin; privacy, IP, safety, claims, regulatory, accessibility and security are the listed examples, and the list is open-ended. How a launch arrives and is handled is recorded under "Launch review process": intake through Jira, Linear, Asana or a doc, plus review SLA, launch tiering and PRD location. A user changes either area with `/product-legal:customize` from the anthropics/claude-for-legal repository.